Halfway through an afternoon, a frontend developer needs his terminal back. His Claude Code session has a build running as a background shell command, a backgrounded subagent reviewing components, and a scheduled task he created with `/loop`. His habit is to open another terminal tab so that nothing gets interrupted.

He can run `/background` (alias `/bg`) instead. It moves the conversation into a background session, a full conversation that runs without a terminal attached and appears in agent view (`claude agents`, in research preview). Running background shell commands, backgrounded subagents, and `/loop` scheduled tasks carry over and keep running. An MCP task on a remote server can also carry over.

The subagent comes with a condition: it moves together with everything it started, so it carries over only when all of that work can move too.